# Briefing: Salesforce in Claude reaches general availability

**What was announced.** An entry in the claude.com changelog, titled "Salesforce in Claude is now generally available," announced the general availability of Salesforce in Claude. Salesforce in Claude is a plugin for Claude, and the changelog files it under the Plugins feature and the Sales department.

**Who can get it.** Two account types are named in the entry: Team and Enterprise. The plugin is available on those Claude plans.

**What the release added.** The plugin already carried sales skills built by Salesforce. General availability brought new skills in three further areas:

- Marketing
- Revenue Cloud
- B2B Commerce

These were added to the Salesforce-built sales skills, so the plugin now holds the sales set together with the three new groups.

**What people can do with it.** The changelog lists four activities that a user can carry out from Claude. A user can research accounts, get ready for calls, check their pipeline, and update Salesforce. The first three concern gathering information and preparing, while the fourth changes what is recorded in Salesforce, and all four happen from Claude.

**In one sentence.** Salesforce in Claude is a generally available, sales-oriented plugin for Team and Enterprise plans that covers account research, call preparation, pipeline checks and Salesforce updates, with Marketing, Revenue Cloud, and B2B Commerce skills as the additions in its general availability release.